A library of 5,000+ portraits is the recommended source of an on-screen creator for a user who brings only a brief to a QuickDesign UGC video. It is one of three options offered whenever the avatar image is missing; the other two are uploading a creator headshot and going ahead with a prose-described creator, which risks a synthetic look. Claude presents the choice with the `AskUserQuestion` tool ahead of any generation, as the QuickDesign CLI skill (`quickdesign`) instructs.